"Not on the list" is one possible result of checking a directly contracted customer against Anthropic's Enterprise Frontier Safeguards (EFS) eligibility list. It sends the platform to its Anthropic account team with a question about that customer. In the meantime, the platform treats them as a customer without EFS, and that treatment lasts until Anthropic approves them.